Granting permission and supplying output are different replies, and Claude Managed Agents (beta) gives each its own event type and ID field. In a multiagent session neither reply requires you to work out delivery, since the server automatically sends it on to the session thread of the subagent that made the call. For a tool waiting on permission, put the call's ID in `tool_use_id` and post `user.tool_confirmation`. For a custom tool waiting on its result, put the ID in `custom_tool_use_id` and post `user.custom_tool_result`.